**Keeping sensitive data away from the MCP client**

When an MCP server collects an API key or runs a third-party authorization flow out of band, the sensitive data it obtains never becomes visible to the MCP client. The user deals with the third-party service directly in a secure browser context, and the server is responsible for verifying on its own who the user is. This division of trust belongs to URL mode elicitation, which the Model Context Protocol proposal SEP-1036 introduced. Created 2025-07-22 and finalized, the proposal omits any protocol changes made since.